**`.map` over `(id, prompt)` pairs to fill a Claude Message Batch**

Calling `.map` on an array of `(id, prompt)` tuples converts each pair into a `BatchCreateRequest`, the Anthropic Rust SDK's type for one entry in the Claude Message Batches API. The mapped array goes straight into `create`, so both prompts below travel as a single batch.

```rust
let requests = [("request-1", "Summarize Hamlet"), ("request-2", "Summarize Macbeth")].map(|(id, prompt)| {
    let params = BatchCreateRequestParams::builder()
        .model("claude-opus-5-6")
        .messages([MessageParam::user(prompt)])
        .max_tokens(16000)
        .build();
    BatchCreateRequest::builder().custom_id(id).params(params).build()
});
let batch = client.messages().batches().create(requests).await?;
```